**Q: Minimum input checks for an AI agent, per Anthropic's Zero Trust guide?**

Basic input validation and length limits. Anthropic's "Zero Trust for AI agents" guide sorts its controls into three tiers, and Foundation is the lowest, described as the minimum viable security for smaller deployments or initial implementations. For input sanitization, which means screening content before an agent processes it, Foundation asks for three things:

- Validate input formats against expected schemas.
- Enforce maximum lengths.
- Reject obviously malformed inputs.

All three checks run before the input reaches the agent. The higher tiers, Enterprise and Advanced, build on these controls by strengthening them, so the schema and length checks stay in place as an organization moves up.